**Interview questions for a .NET role that builds on the Claude API, with strong answers**

**Q1. How would you learn a prompt's input size without generating a reply?**
A good candidate reaches for `client.Messages.CountTokens` in Anthropic's C# SDK and reads `InputTokens`, a `long`, from the `MessageTokensCount` result:

```csharp
MessageTokensCount result = await client.Messages.CountTokens(new MessageCountTokensParams {
    Model = "claude-opus-5-6",
    Messages = [new UserMessageParam { Content = "Hello" }],
});
long tokens = result.InputTokens;
```

**Q2. Your request has tools. What is different about the counting call?**
The two `Tools` properties have different union types. Counting uses `MessageCountTokensTool`, while `MessageCreateParams.Tools` uses `ToolUnion`. The compiler flags the mismatch in the cases where it matters.

**Q3. A teammate wrote the system prompt as an array of `SystemTextBlockParam`. What is wrong?**
Two things. No type by that name exists, and system blocks are ordinary `TextBlockParam` objects. An array literal also fails to convert to `MessageCreateParamsSystem`, so the value must be a concrete `new List<TextBlockParam> { ... }`.

**Q4. Write the message that sends a base64 PDF for summarizing.**

```csharp
new UserMessageParam {
    Content = new List<ContentBlockParam> {
        new DocumentBlockParam { Source = new Base64PdfSource { Data = base64String } },
        new TextBlockParam { Text = "Summarize this PDF" },
    },
}
```

Extra credit goes to candidates who leave out `MediaType` and `Type` and can say why: `Base64PdfSource` fills in `"application/pdf"` and `"base64"` itself.

**Q5. What else can `Source` hold?**
It is the `DocumentBlockParamSource` union. Apart from `Base64PdfSource`, its options are `FileDocumentSource`, `ContentBlockSource`, `PlainTextSource` and `UrlPdfSource`.